Marcus has a sore wrist and would like to speak his longer prompts to Claude instead of typing them. He opens VS Code's Command Palette, types "Claude Code", and finds nothing about speaking.

The Claude Code VS Code extension does support voice dictation, but the command that controls it, `claude-vscode.toggleDictation`, isn't listed in the Command Palette. He uses its shortcut instead: `Cmd+D` on Mac, or `Ctrl+D` on Windows and Linux. The same shortcut starts dictation and stops it.

The shortcut requires Claude to be focused. When Marcus is working in a code file, he first runs the Focus Input command to move focus to the prompt box (`Ctrl+Esc` on his Linux machine, `Cmd+Esc` on Mac), and then presses `Ctrl+D` to begin dictating.